**Learning Claude Code features without leaving the session**

*Question:* I've been using Claude Code for about a week and I suspect I only know a small slice of what it does. Reading long reference pages puts me to sleep. Is there anything more hands-on built in?

*Answer:* Try `/powerup`. This Claude Code command helps you discover features through quick interactive lessons, and the lessons come with animated demos. Send it at the very start of a message, since that is the only place a command is recognized:

```
/powerup
```

For a plain list of available commands instead of lessons, type `/` or run `/help`.